Before adding anything to his team's Claude setup, Tobias, an office manager at a Munich import business, likes to know who stands behind it. A colleague has suggested a plugin for looking up French trading partners, and Tobias asks who built it and where its information originates.

The plugin is Contract-Factory — Sociétés & SIREN, and its provider is Contract-Factory, a French platform for forming and managing companies. The French text of the marketplace listing says "Données proposées par Contract-Factory, plateforme française de création et de gestion de sociétés", and the English text calls Contract-Factory "a French company-formation platform". Tobias therefore has two names to note. Contract-Factory supplies the plugin and offers the data, while the listing names France's National Business Register (Registre National des Entreprises, RNE) as the place the company records come from.